# Troubleshooting managed SSH sessions in Claude Desktop

SSH sessions in Claude Desktop run Claude Code on a remote machine. These entries cover hooks copied from a plugin into that machine's managed settings, and machine creation from Desktop.

**I can't tell whether the copied hook or the plugin's hook blocked an action.**
Mark the copy by adding a test word to the message that the copied script blocks with. Start a new SSH session as a user the hook applies to, then attempt something harmless that should be blocked. A block message containing your word is a pass, and you then take the word out of the script.

**The test doesn't pass.**
Recheck the plugin variables that you replaced, the programs that the scripts call, and the permissions on the scripts' folder. Also confirm that Claude Code applies the source that holds the hook, either the machine's managed settings file or its Claude Code MDM (mobile device management) policy, and that everyone the hook applies to can read the file.

**We started delivering server-managed settings or a Claude Code MDM policy after adding the hook.**
Check again how the managed settings combine, and retest the hook. By default Claude Code selects one managed source by rank and ignores most keys in lower-ranked sources. Moving the hook into server-managed settings is not the fix, because those settings also reach computers that don't have the hook's scripts.

**Create Dev box is missing from the environment selector.**
An `sshHostCommands` entry named `Dev box` normally appears as **Create Dev box** under **SSH** or **Other machines**. The item is absent while local sessions are turned off, which is what the `disableDesktopLocalSessions` key does. It also requires the version and account listed in the settings reference.